The tres-invoice-bill-matching skill, part of the TRES Finance plugin for Claude Code, warns that TRES GraphQL field names, enum values and argument shapes can drift. When a query or mutation errors with "unknown field" or "invalid enum", the skill tells Claude to inspect the schema with one of two calls and adjust the operation instead of guessing:

```
introspect(<TypeName>)
build_query(<operationName>)
```

The placeholders stand for the name of the type or of the operation in question.